Which agreement applies when an eligible organization adopts Zero Data Retention with customer-owned storage for Claude's most capable models? It is the organization's own agreement with Anthropic, which may be, for instance, the Service Specific Terms, the Internal use only terms or the Commercial Terms of Service. The offering provided under that agreement is still in beta and is named Enterprise Frontier Safeguards (EFS).